**Q: Mounted a GitHub repo in a Claude Managed Agents session, and the agent doesn't see my skills. They're in `tools/.claude/skills`. What's wrong?**

A: The directory is in the wrong place. Automatic discovery looks at the `.claude/skills` directory at the root of the mounted repository, and yours is nested under `tools/`. Move the skills to the root-level `.claude/skills`. Timing matters as well: skills are discovered at session start, so start a new session that mounts the repository after you make the move. Skills found this way are available to the agent for that session. Loading skills from a GitHub repository was added to Claude Managed Agents on August 7, 2026.